`autoMemoryDirectory` is a Claude Code setting, added in version 2.1.74, that configures a custom directory for auto-memory storage. The next release, 2.1.75, also touched memory: it added last-modified timestamps to memory files. The purpose of those timestamps is to help Claude reason about which memories are fresh and which are stale.